**Our fastest acceptable Claude setup costs more than we pay today, though it's within the limit. Should the cheaper runner-up be discarded now that full evals are done?**

Possibly not. After the full eval of a model x effort x thinking latency sweep, more than one configuration can move on to the next stages:

- the best configuration within the cost limit per task;
- the best at no more than today's cost, where that is a different one;
- every configuration tied with either of those.

Tied means your test for a difference in seconds can't separate them. In your case the leader costs more than today, so carry forward the best option at today's cost or less too, plus any ties.